**Design note: how access works when Claude connects to an external service**

A connector links Claude to an outside tool such as an email account or a project tracker. Connecting one is a grant of access: Claude gains the ability to read data in that service and, in some cases, to modify it. Three properties limit the grant.

**It is scoped.** The permissions are specific to what the connector needs. They are also adjustable one by one, since each application's menu lets the user toggle individual permissions on and off.

**It is bounded by the user's own access.** Claude sees what the connecting person sees. An employee who connects a work email account gives Claude access to that employee's inbox only. The CEO's inbox stays out of reach, because the employee has no access to it.

**It is revocable at any time.** There are two routes for ending access. The user can disconnect the service in Claude under Customize > Connectors, or remove the access through the third-party service's own security settings.

Choosing what to install remains the user's responsibility. Anthropic maintains a directory of connectors, and when a tool has no entry there, it may be possible to add a custom connector that the user finds or builds. The guidance for custom connectors is the same as for Skills: install only from trusted sources.